Receiving a Claude API reply piece by piece in PHP has one precondition: the HTTP client must hand over the response body incrementally. Given such a client, the Anthropic PHP SDK delivers the reply as Server-Sent Events (SSE), and each event exposes a `type`.

```php
use Anthropic\Messages\Model;

$client = new Client();

$stream = $client->messages->createStream(
    maxTokens: 1024,
    messages: [['role' => 'user', 'content' => 'Write a short poem.']],
    model: Model::CLAUDE_OPUS_5_6,
);

foreach ($stream as $event) {
    echo $event->type . PHP_EOL;
}
```

Compared with an ordinary request, the arguments shown stay the same and the method changes from `create` to `createStream`.